Spring cleaning falls to a nonprofit's volunteer data steward. She wants to fix the description on one collection of tables without touching its other settings, and remove an obsolete collection along with everything in it.

In the BigQuery REST API these collections are datasets, addressed at `/projects/{p}/datasets/{d}`. The bigquery-api skill in claude-tag-plugins gives three methods for changing one. `PATCH` is a partial update, where only the fields being changed are sent. `PUT` is a full replace. `DELETE` deletes the dataset, and `deleteContents=true` drops its tables too.

For the description she picks `PATCH`, since `PUT` would replace the whole dataset definition. For the obsolete dataset she adds the parameter.

```
PATCH /projects/{p}/datasets/{d}
{"description": "Donor events"}

DELETE /projects/{p}/datasets/{d}?deleteContents=true
```